Impurities, route, target biology and pre-existing antibodies are decisive for a protein's immunogenicity, and none of them can be computed. T-cell epitope content and aggregation can be, which makes them the computable share of the question. Even that share was left uncalculated in the developability comparison for de novo miniprotein designs given by the binder-gauntlet back-tests page in Anthropic's anthropics/life-sciences repository, which draws this distinction.